Deleting a transcript is up to you: in Claude Managed Agents, sessions are stateful resources whose transcripts remain until removed. Eligibility for zero data retention (ZDR) is limited to self-hosted Managed Agents under Legacy ZDR. These retention terms apply to the feature that runs an agent on a recurring cron schedule, scheduled deployments, which carries beta status on Claude Models on Google Cloud (Anthropic managed), Claude Platform on AWS and the Claude API.